# `thread.NewToolRunner`

`thread.NewToolRunner(tools)` runs the tool loop over a message thread in the Anthropic Go SDK. A message thread is a beta feature, created with `client.Beta.Messages.NewThread(...)`, that keeps the conversation on the server so each request sends only new messages. When a thread will be used with a tool runner, set its credentials and MCP servers at creation rather than per call.

```go
thread.NewToolRunner(tools)
```